Before a sprint starts, the tech lead of a language-learning app writes a readiness checklist for connecting Claude to the team's vocabulary MCP server. She wants to know what to ask the infrastructure group for.

For MCP tunnels on Claude Platform, a research preview feature, a deployment with the Anthropic Helm chart has three infrastructure prerequisites besides a tunnel and a way to authenticate to the Tunnels API.

The first is a Kubernetes cluster the team can deploy to with `helm` and `kubectl`. The second is outbound connectivity from that cluster to two destinations:

| Destination | Port and protocol |
| --- | --- |
| `api.anthropic.com` | 443 TCP |
| Tunnel edge | 7844 TCP and UDP |

The third is at least one running MCP server. The cluster must be able to reach it at the address the team lists under `gateway.config.routes` in `values.yaml`.